**`allowedEgressHosts` in a full Claude Desktop profile**

`allowedEgressHosts` is the key through which a Claude Desktop MDM profile sets the hosts that shell commands in Code sessions can reach. It belongs in a profile that holds the whole configuration, where the profile supplies the host list itself. Keep the key out of a profile or policy that sets no connection: there it causes the profile to replace the user's configuration, and the app starts with nothing to connect to.